**When an Agent SDK Workshop exercise fails**

If something stops working in the Agent SDK Workshop for the Python Claude Agent SDK, the first move is to confirm that the Python version, the Anthropic API key and the SDK are in order. Most setup problems surface in that verification, which is also meant to be run ahead of the first exercise. The command that performs it is:

```bash
./workshop check
```

Windows users type `python workshop check` instead.